Marek, a freelance mobile developer, tuned his workflow on Sonnet 5 and keeps typing the full model ID because he wants that version and not whichever one the short name `sonnet` gives him. He would like the short name to mean his version.

In Claude Code, short names such as `sonnet` are model aliases, and four environment variables control what they resolve to: `ANTHROPIC_DEFAULT_SONNET_MODEL` for `sonnet`, `ANTHROPIC_DEFAULT_OPUS_MODEL` for `opus`, `ANTHROPIC_DEFAULT_HAIKU_MODEL` for `haiku`, and `ANTHROPIC_DEFAULT_FABLE_MODEL` for `fable`. Marek sets the Sonnet one in the `env` block of his settings:

```json
{
  "env": {
    "ANTHROPIC_DEFAULT_SONNET_MODEL": "claude-sonnet-5"
  }
}
```

Now `sonnet` resolves to `claude-sonnet-5`. These variables have a second effect worth knowing: they also control which version the account-type default uses.